**Using one argument at a time in a Claude Code skill**

To place individual arguments at different spots in a Claude Code skill's `SKILL.md` body, refer to them by position. Positions are 0-based: the first argument is number 0 and the second is number 1. Values are split with shell-style quoting, so in `/my-skill "hello world" second` the quoted pair `hello world` fills position 0 and `second` fills position 1. The placeholder is `$ARGUMENTS[N]`, and the short form `$N` does the same job, as in `$0` and `$1`.